A team runs an audiobook script service on a job queue. When a long script pauses, they want to store what is needed to continue in a database column and finish the job later, perhaps with some request settings adjusted. They have three questions: how wide the column must be, how long the job can wait, and what they may alter.

Resumable Messages, a beta feature of the Claude Messages API (beta header `resumption-2026-10-08`), handles the pause. A resumable response carries `{"type": "available", "token": "..."}` in `stop_details.resumption`; in a stream, the token arrives in the `message_delta` event.

The feature has request rules and limits that answer all three questions. Resumable Messages requests and limits covers which fields can change between the requests of a turn, the token's lifetime and size, and stops that return no token. The team should check those rules before fixing the schema and retry schedule.